**Tutorial: loading a workspace's limits into a gateway at startup (Python SDK)**

A gateway in front of the Claude API can read its limits from the Rate Limits API instead of hardcoding them. The endpoint `/v1/organizations/workspaces/{workspace_id}/rate_limits` returns only the workspace's overrides by default, meaning the values stored on the workspace itself. Adding `include_inherited=true` brings in the organization's values, so one call covers everything that applies.

The call needs Admin API credentials, and keys scoped to a single workspace don't work. The default client reads the Admin API key from `ANTHROPIC_API_KEY`.

```python
import anthropic

client = anthropic.Anthropic()

rate_limits = client.organization.workspaces.rate_limits.list(
    "wrkspc_01JwQvzr7rXLA5AGx3HKfFUJ",
    include_inherited=True,
)

table = {}
for entry in rate_limits:  # more pages are fetched automatically
    for model in entry.models or []:
        table[model] = {
            limit.type: (limit.value, limit.source.type) for limit in entry.limits
        }
```

Keying the inner dictionary by `limit.type` loses nothing, because each limiter type appears once per entry. The types listed are those the organization has a value for on that group, plus any the workspace overrides. The stored override is shown where one exists, and the organization's value fills the rest.

The second item in each tuple records where the number came from. For `claude-opus-5-5`, the table might hold `(1000, "workspace")` for `requests_per_minute`, whose `org_limit` is 4000. Beside it could sit `(800000, "organization")` for `output_tokens_per_minute`, an inherited value that equals its `org_limit`. Models in one group share that group's limits, so the gateway should not count each row as separate capacity.

If the flag comes from configuration, check it before sending. `include_inherited` is optional and defaults to `false`, and anything other than a boolean returns a 400 error.